**Q: Am I right that the Pyvar Alm plugin for Claude handles the Basel interest rate shock scenarios as well as gap analysis?**

Yes, going by its listing on the Claude marketplace. The listing says that the functions of the plugin's `pyvar-alm` skill include the six BCBS IRRBB shocks, meaning the Basel Committee on Banking Supervision's shocks for interest rate risk in the banking book. For gap analysis, it names both duration gap and repricing gap. Pyvar Alm's listing also covers simulation of NII (net interest income) and EVE (economic value of equity), models for non-maturity deposits (NMD) and for prepayment, and FTP (funds transfer pricing). These belong to the 33 functions that the skill runs on the live pyvar.com API.